**Preferences, personal details and destinations in a travel plugin**

Travel booking involves more than searching fares and rooms: there are destinations, preferences, personal details and a payment method to deal with. Tools named `get_traveller_profile`, `edit_my_details` and `change_payment_method` relate to the profile and account, while `add_preference`, `remove_preference` and `get_preferences` concern preferences. Alongside them are `answer_booking_question`, `explore_destinations` and `present_destinations`. These nine tools appear in the Claude marketplace listing for LetsFG, a plugin that books flights and hotels.